`--format json` is the flag to add when a list command of the Anthropic CLI (`ant`) does not honor `--transform`, `-r` or `--max-items` at a terminal. Without any `--format`, a list run at a terminal opens `explore`, the CLI's interactive TUI, and `explore` ignores those three flags on both lists and streams. Stating `json` keeps the list out of the TUI so that the path, the unquoting and the cap can apply.

```sh
ant beta:agents list --transform '{id,name,model}' --max-items 5 --format json
```